An agent tidying a photo-library service's storage asks to run a tool call against the wrong folder. The developer wants to refuse, and she also wants the agent to learn which folder she meant.

She is attached to the Claude Managed Agents session with `ant beta:sessions connect` (ant CLI version 1.32.0 or later). When a tool call awaits approval, the terminal's input line becomes **Allow tool call?** and offers three choices:

- **Yes**
- **No**
- **No, and tell the agent why**

The third choice fits. She selects it and types a reason, such as "Use the archive folder, not the originals." The CLI sends her decision to the session as a `user.tool_confirmation` event, and the reason she typed travels in that event's `deny_message`. She does not need to construct the event by hand.